While configuring developer sign-in for a podcast-editing service, an engineer copied a list of scopes from an example and wonders whether those values are right for his own identity provider. The service's agents run on a self-hosted Claude Managed Agents server.

The right values follow from the audience. In the issuer entry under `auth.issuers`, `audiences` lists what a token's `aud` claim may carry. The `login_scopes` field lists the scopes that the provider needs in order to issue a token whose `aud` is one of those values.

```yaml
audiences: [api://cma-server]
login_scopes: [openid, cma-server.access]
```

With this entry, the two scopes are correct if requesting them makes the provider issue a token for `api://cma-server`. The engineer checks which scopes his provider needs for the audience he listed, puts those in `login_scopes`, and restarts the servers.